**Q: A colleague's snippet has `budget_tokens` in a Claude API call. What does that belong to?**

`budget_tokens` is a parameter of extended thinking in the Claude API. It comes with requirements of its own, so a value copied from someone else's code is worth checking before you reuse it. Anthropic lists those requirements, the other extended thinking parameters and usage examples at `https://platform.claude.com/docs/en/build-with-claude/extended-thinking.md`. Because that URL ends in `.md`, fetching it with `curl` returns Markdown. One more check applies: the Claude API's thinking configuration differs from model to model, so confirm how your target model is configured for thinking before you assume that your colleague's request works for it unchanged.